**Q: How does Claude Code's `diff` mod avoid auto-opening onto an empty pane, and when does it retry?**

An open that nobody asked for starts its own fetch of the changes, after any fetch already running. The pane opens only if that fetch succeeds, lists a file, and the person has not opened or closed the pane in the meantime. Because of those checks, an automatic open never lands on an empty state such as `No changes this session` or `Diff unavailable`.

If the pane does not open, the timing of the retry depends on what happened during the fetch. When an edit or shell command landed during it, the mod asks again as that fetch ends. Otherwise it asks at the next edit or shell command that lands.